**Q: The plugin upload succeeded, so Claude Tag has the skill in every channel now, right? It doesn't seem to be using it.**

No, uploading doesn't switch anything on. After you upload a plugin archive for Claude Tag, the plugin, which is a package of one or more skills, is in your organization's catalog but isn't attached anywhere. Until an admin attaches it, it isn't available in channels, and that would explain what you're seeing.

To attach it, an admin can open a bundle's page and select **Add**, then **Plugin**, or add it for all of Slack from the **Skills and plugins** tab under **Claude's access**.